Filler costs points when a CLAUDE.md file is graded. If the file is mostly filler, or just restates obvious code, it gets 0 of a possible 15. Verbosity in places yields 5, and some padding in otherwise mostly concise text yields 10. All 15 go to dense, valuable writing that skips obvious information, avoids repeating code comments and makes every line add value. This scale belongs to the Conciseness criterion of the claude-md-improver skill in the CLAUDE.md Management plugin.